A database designer for a yoga studio's booking site is storing information about a class that repeats every Tuesday on Zoom. He sees two different identifiers in the data and needs to know how long each lasts and what each one points to.

The API Architecture reference in the Zoom Plugin, a partner-built Claude plugin in Anthropic's knowledge-work-plugins repository, distinguishes them. In the Zoom REST API, the Meeting ID is a numeric identifier for the meeting. It is reusable for recurring meetings and expires 30 days after last use. The UUID is a unique identifier for one specific meeting instance. It never expires, and a new one is generated for each occurrence of a recurring meeting. For his studio, the Tuesday class can keep one Meeting ID from week to week, while each individual session gets its own UUID.